**Experimental features in Claude Code Action**

Claude Code Action is a general-purpose Claude Code action for GitHub pull requests and issues, kept in the repository anthropics/claude-code-action. Its file `docs/experimental.md`, titled "Experimental Features", opens with a warning: "Experimental features are considered unstable and not supported for production use. They may change or be removed at any time." The same file goes on to cover automatic mode detection, including tag mode and agent mode, and the use of `claude_args` for advanced mode control.